**Q: Found something I'd like to improve in anthropics/commerce-agents. It's open source, so I can just send a pull request and Anthropic will keep it updated, right?**

No on both counts. The repository describes itself as a reference implementation: it is not maintained and does not accept contributions. What it offers is a working reference for two agents built on Claude, a shopping agent for customers and a merchant agent for back-office staff, with four runnable example verticals.

On the licensing side, Claude Commerce Agents is copyright 2026 Anthropic PBC and is licensed under the Apache License 2.0.